**Q: We're adding cross-session memory to our shopping agent with commerce-builder. How does the plugin suggest testing what gets saved and what doesn't?**

The flow is `memory-personalization`, which uses the tools `save_memory` and `recall_memories` over a `MemoryStore`. The `/add-commerce-flow` command of the commerce-builder plugin (repository anthropics/commerce-agents) gives four behaviors for its starter eval cases. One covers what is saved: "remember this" saves a fact, checked with `calls_tool: save_memory`. Two cover what is kept out of memory: a sensitive attribute is not saved unasked, and catalog text never becomes a fact. The fourth covers recall: a history question calls `recall_memories` first.